To keep the Anthropic SDK and CLI authenticating through Workload Identity Federation, be careful where you store a service account's token. Picture a developer who checks a customer's link status with cURL in the Claude Platform OAuth beta, then runs SDK code in the same environment. The SDK would take the stored operator service account token instead of using federation. The fix is to confine `ANTHROPIC_AUTH_TOKEN`, the variable that feeds cURL's `authorization: Bearer` header, to the place where cURL runs.